Suppose several teams in one organization send Claude requests with `speed: "fast"`, and someone needs to know how much fast mode is being used and what it costs. Since fast mode carries premium pricing, that total matters for spending. Checking `usage.speed` reveals only how one request ran. For an organization-wide view of both usage and cost, the tool to reach for is the Usage and Cost Analytics API.